Printing what Claude wrote means picking the text blocks out of `response.Content`, the blocks returned by `client.Messages.Create` in the Anthropic C# SDK. A plain loop can test every block and skip the ones that aren't text, using `block.TryPickText(out var text)`. Code that imports `System.Linq` can get the same blocks with `response.Content.Select(b => b.Value).OfType<TextBlock>()`. In both cases the string is `text.Text`.

```csharp
foreach (var block in response.Content)
{
    if (!block.TryPickText(out var text)) continue;
    Console.WriteLine(text.Text);
}
```